Choosing a first Claude Code loop starts with a single task that you yourself are holding up. Three questions help reveal which part is delegable: whether you can write the check that verifies it, whether the goal is sufficiently clear, and whether the work comes in on a schedule. After that, the loop is run, watched for stalls or over-reach, and revised. This starting procedure for loops, which are agents repeating cycles of work until a stop condition is met, comes from Delba de Oliveira and Michael Segner's "Loop engineering: Getting started with loops" (June 30, 2026).